# Incident runbook: a Microsoft Entra token for the Claude API has leaked

**Applies to:** Azure managed identity workloads that reach the Claude API by Workload Identity Federation, exchanging an Entra-issued JWT for an Anthropic access token.

**Trigger:** the raw Entra token turns up somewhere it should not be, such as a debug log.

**Action:** disable the federation rule, the Anthropic resource that matches the token's claims and targets a service account.

**Why waiting is risky.** The issuer for these workloads has to be configured with `max_jwt_lifetime_seconds: 86400`. Azure puts up to 24 hours between a managed identity token's `iat` and `exp`, keeps each resource's token cached for that window, and has no option to refresh it early. A longer accepted lifetime leaves a leaked token exchangeable for longer.

**Finding the rule.** Look for the rule whose `oid` claim is the object ID of the affected identity. A typical one for v2.0 tokens:

```json
{
  "name": "azure-inference-worker",
  "issuer_id": "fdis_...",
  "match": {
    "audience": "<APP_ID>",
    "claims": {
      "oid": "<object ID>",
      "tid": "<TENANT_ID>"
    }
  },
  "target": {
    "type": "service_account",
    "service_account_id": "svac_..."
  },
  "workspace_id": "wrkspc_...",
  "oauth_scope": "workspace:developer",
  "token_lifetime_seconds": 600
}
```

**A misreading to avoid.** The `600` in that rule does not mean the leaked token dies in ten minutes. `token_lifetime_seconds` governs the Anthropic access token that comes back from the exchange, which the Anthropic SDK refreshes on the workload's behalf. It has no bearing on how long the Entra token lives.

**Follow-up.** Check how narrowly each rule matches. A tight `oid` match restricts which identities are able to exchange a token.